**Q: If I add a regulator or a new internal policy through `/regulatory-legal:customize`, what else in the plugin picks it up?**

The customize skill in Anthropic's claude-for-legal regulatory-legal plugin spells out both cases as examples of the downstream explanation Claude should give.

When you add a regulator to the watchlist, `/reg-feed-watcher` will sweep that regulator on its next run, and `/policy-diff` will accept inputs from that regulator's rulemaking feed.

When you add a policy to the library, `/policy-diff` will include it when matching new rules against the library, and the comment tracker will tag comments affecting that policy.

In both cases, the skill has Claude explain these effects and confirm with you before the change is written to the config.